Document type determines how the Claude API's citations feature chunks content into citable units. Plain text documents are automatically split into sentences. PDFs have their text extracted first, and that text is then split into sentences too. Custom content documents are handled differently: the API takes the content blocks you supply as they are and applies no further chunking.